To produce the best available report for a Claude app eval in one command sequence, stay in the user's project and address the Claude API skill's scripts by full path. The results path `.claude/hillclimb/<flow>/` resolves against the project, while the scripts resolve against the skill's base directory, so `cd` is avoided.

```bash
R="<base directory>/shared/evals/report"
B="$R/build-report.mjs"; [ -f "$B" ] || B="$R/build-report-lite.mjs"
node "$B" .claude/hillclimb/<flow>/
```

Here `<base directory>` stands for the "Base directory for this skill" shown at load time. These lines run `build-report.mjs` when present and `build-report-lite.mjs` when it is missing.